Viktor teaches a programming workshop and wants students to watch Claude Code tick off steps on screen, but on his model, one later than Opus 4.7, the task list stays blank.

He needs to opt in to the task-tracking tools, which populate that list. One way is an environment variable set before starting:

```bash
CLAUDE_CODE_ENABLE_TODO_TOOLS=1 claude
```

Another is naming one of the tools in `--allowedTools`:

```bash
claude --allowedTools TaskCreate
```

A third is listing the tools (`TaskCreate`, `TaskGet`, `TaskUpdate`, `TaskList`) in `--tools`. That flag restricts the session's built-in tools to the ones it names, so Viktor must also include the other built-in tools he uses, such as `Read` or `Bash`. In the Agent SDK, the `allowedTools` and `tools` options work the same way as the two flags.